For S3 Inventory reports to arrive in a customer-held Enterprise Frontier Safeguards (EFS) bucket, the Amazon S3 service principal `s3.amazonaws.com` needs write access to `inventory/` and `safeguards-data/inventory/`. The Terraform-created bucket policy grants it narrowly: the source must be the bucket's own account and ARN, and the ACL must be `bucket-owner-full-control`. That allowance is `S3DeliversInventoryReports`. Separately, any request that arrives with `aws:SecureTransport` false is rejected whoever sends it and whatever S3 action it uses, through the statement called `RequireTls`.